**My Bedrock Managed Agents session definitely has resources attached, yet the session list shows `"resources": []`. Did they get dropped?**

An empty array there doesn't mean the session has no resources. The beta Amazon Bedrock List Sessions endpoint (`GET /anthropic/v1/sessions`) shows only memory store resources, so a session whose resources are all of other kinds gets an empty list. Memory stores also appear in short form, with a type tag and two IDs:

```json
{
  "id": "sesrsc_011CZkZB2nPq8yVxKdE4wQ1a",
  "memory_store_id": "memstore_01Wf3kQ8tZxB2mVr7HcJ4aNd",
  "type": "memory_store"
}
```

Here `id` identifies the resource and `memory_store_id` identifies the attached store. Retrieve the session to read every resource in full.